The reg-gap-analysis skill in the privacy-legal plugin of Anthropic's claude-for-legal repository tells Claude to load the company's current state from `~/.claude/plugins/config/claude-for-legal/privacy-legal/CLAUDE.md`. Three parts of that file matter. `## Privacy policy commitments` holds what the company has publicly promised. `## Regulatory footprint` shows what already applies. The systems list under `## DSAR process` (DSAR meaning data subject access request) shows what the company actually does operationally. The diff against a new regulation also draws on the practices documented in PIAs, the company's privacy impact assessments.